**Q: My startup check aborts the run whenever an MCP server isn't `"connected"` in the Claude Agent SDK init message. It keeps tripping on `"pending"`. That's a failure, isn't it?**

Not on its own. In the init message, the `system` message with subtype `init` that Claude Code emits at the start of a query, `"pending"` can mean any of three things:

- The server hasn't connected yet.
- The server's tool list was served from the cache.
- The connection deadline expired. A server in that situation reports `"pending"` or `"failed"` depending on timing.

Change the check to look for `"failed"` or `"needs-auth"`. For pending servers, check again later with `mcpServerStatus()` in TypeScript or `ClaudeSDKClient.get_mcp_status()` in Python.